`AnthropicClient.ApiKey` supplies an explicit key in the Anthropic C# SDK, and any assignment to it, null included, stops the client from reading an `ant auth login` profile. Reserve the property for cases where a specific Claude API key must be injected, and never write the key as a literal. This pattern reads it from a variable and throws if the variable is missing:

```csharp
AnthropicClient client = new() {
    ApiKey = Environment.GetEnvironmentVariable("MY_API_KEY") ?? throw new Exception("MY_API_KEY is not set")
};
```